**Scope of a Claude Code artifact**

A Claude Code artifact is a web page, published from your session to a private URL on claude.ai. Anything you can express in HTML, CSS, and inline JavaScript is in scope, including annotated diffs, grids of alternatives, and interactive sliders. An internal tool that needs a backend is a different case: deploy it on your own infrastructure instead of publishing an artifact. Artifacts are available on Pro, Max, Ultra, Team, and Enterprise plans.